`ComputerScreenshotToolUseBlock` and `ComputerScrollToolUseBlock` are tool-use blocks of the computer toolset in the Claude Messages API, and both have the same six fields. The `input` type and the `name` value depend on the action, while `type` and `toolset_name` hold fixed values. The `id` string must match a pattern. The scroll block is laid out as follows:

```
type: "tool_use"
id: string            (pattern: ^[a-zA-Z0-9_-]+$)
caller: ToolUseCaller
input: ComputerScrollInput
name: "scroll"
toolset_name: "computer"
```